Anthropic's directory submission form is the route by which a developer gets an MCP server to appear in Claude products. A server listed through it becomes a directory connector, meaning an MCP server that sits in the Anthropic Directory after Anthropic's review. The listing shows up as a named card with a logo, and users can find it by browsing or searching. Publishing the server to the open MCP Registry or the `modelcontextprotocol/servers` GitHub repository doesn't replace the form.